**Keeping remote websites away from a local MCP server**

A remote website could reach a Model Context Protocol (MCP) server on a developer's own machine through DNS rebinding if the server lacks protection. The Streamable HTTP transport (revision 2026-07-28) counters this with three measures. Validating the `Origin` header is a MUST. Authenticating all connections properly is a SHOULD. The third, also a SHOULD, applies when the server runs locally: avoid 0.0.0.0, which means all network interfaces, and bind only to localhost at 127.0.0.1.